To deliver a local MCP server as one installable file, three things go into a zip archive. The first, `manifest.json`, describes the server's identity, entry point, config schema and compatibility. The second is a `server/` folder containing the code, for instance `index.js`, with dependencies bundled in `node_modules/` or vendored. The third is the image `icon.png`. The resulting archive, named something like `my-server.mcpb`, is an MCPB bundle, as documented by Anthropic's build-mcpb skill in the mcp-server-dev plugin.